Adding a trusted skill registry to the Legal Builder Hub plugin, from Anthropic's `claude-for-legal` repository, can be done in two ways: through the `/legal-builder-hub:registry-browser` command, or by hand in the plugin's configuration file. Out of the box, the default registry list in that file holds only `lpm-skills`. Updating the plugin does not wipe the file, which lives at this path:

```
~/.claude/plugins/config/claude-for-legal/legal-builder-hub/CLAUDE.md
```